**House style guide: where things go in an agent definition**

Our team writes agents for Claude Managed Agents (beta) in several languages. These rules keep the definitions consistent.

**Rule 1: persona in `system`, work in user messages.** The system prompt sets how the agent behaves and who it is. The job at hand belongs in a user message. "You are a helpful coding agent." is system prompt material, while "Rename the config loader and update its callers" is a user message.

**Rule 2: choose between MCP servers and Skills by what is missing.** If the agent lacks a standardized third-party capability, list a Model Context Protocol (MCP) server in `mcp_servers`. If it lacks domain-specific context, add a Skill to `skills`, which supplies that context with progressive disclosure.

**Rule 3: one purpose per label.** `name` is required and should read well to a person. `description` explains what the agent does. Tracking data such as a project code goes in `metadata`, which accepts arbitrary key-value pairs for our own use.

**Rule 4: spell fields the way your SDK does.**

| API field | SDK spelling |
| --- | --- |
| `system` | Ruby `system_`; C# and Go `System` |
| `mcp_servers` | Java and PHP `mcpServers`; C# `McpServers`; Go `MCPServers` |
| `skills` | C# and Go `Skills` |
| `name`, `model`, `tools` | C# and Go `Name`, `Model`, `Tools` |
| `multiagent` | C# and Go `Multiagent` |
| `description`, `metadata` | C# and Go `Description`, `Metadata` |

Reviewers should look closely at the MCP field in C# and Go code, since the two spellings differ only in capitalization.